**`brew upgrade` for Claude Code**

The `brew upgrade` command is how a Homebrew installation of Claude Code gets new features and security fixes, because Homebrew installations do not auto-update. The argument has to match the cask that was installed. For the stable-channel cask:

```bash
brew upgrade claude-code
```

For the latest-channel cask:

```bash
brew upgrade claude-code@latest
```

This differs from the native install of Claude Code, which updates in the background automatically.